# Worked example: a 4.7× campaign that reports 194×

This example comes from the chain-seams guide (`shared/chain-seams.md`) in Anthropic's Small Business plugin, which covers errors that arise when one skill in a command hands a value to the next.

**The business.** A roaster with four cafés and a wholesale book. For Q2 2026, its QuickBooks P&L shows USD 971,794 for the whole company, while Shopify shows USD 23,653 for the online store. Online sales are 2.4% of the business, which the guide calls normal rather than broken.

**The handoff.** The chain passes the QuickBooks figure to a growth skill so that both halves work from one number. Sharing a figure this way is sound only when both steps measure the same thing, and here they do not.

**The result.** Ad spend is divided into USD 971,794 of revenue that the ads could not have produced. A campaign with a real return of 4.7× is reported as 194×, and the owner uses that figure to set next quarter's budget.

**The warning sign.** A ratio an order of magnitude better than the industry could plausibly deliver is the guide's "tell." Before reporting such a number, Claude is to check what went into the calculation.

**The correction.** The company total may travel down the chain as context, but it must stay out of any ratio computed by a skill that measures a narrower universe. Return on spend, conversion, revenue per channel and share of product are each computed against the base that the channel can touch, and the output names both figures:

> "Online revenue was USD 23,653 of the quarter's USD 971,794. Ad return below is against the online figure, because that is the only revenue these campaigns could reach."